**Q: Our team reaches Claude through Microsoft Foundry, and I keep seeing skill examples written for `api.anthropic.com` with an `Authorization` header. What should the URL and auth look like for us?**

On Microsoft Foundry, the beta Get Skill request goes to your Foundry resource's own host, `$ANTHROPIC_FOUNDRY_RESOURCE.services.ai.azure.com`. The path starts with `/anthropic`, followed by `/v1/skills/` and the skill ID. Your Foundry key is sent in a header named `api-key`, with no `Bearer` prefix:

```bash
curl https://$ANTHROPIC_FOUNDRY_RESOURCE.services.ai.azure.com/anthropic/v1/skills/$SKILL_ID \
    -H 'anthropic-version: 2026-10-21' \
    -H "api-key: $ANTHROPIC_FOUNDRY_API_KEY"
```

The version header is the same `anthropic-version: 2026-10-21` that the `api.anthropic.com` example uses.